**Q: What is generative AI like Claude actually good at right now?**

Three current strengths of generative AI, the kind of AI that creates new content, stand out:

- **Versatility across tasks.** One assistant can take on many different kinds of work.
- **Conversational flow.** You can work with it through back-and-forth dialogue.
- **Connecting to external tools.** It can be linked to tools outside the conversation itself.

These are among the strengths of large language models such as Claude, and the list is not exhaustive. They also come alongside real limits, including knowledge cutoffs and hallucinations, so it helps to see them firsthand. You can check versatility, for example, by asking Claude to explain a topic you know well to three different audiences and judging the results yourself.